**Headers of List Session Threads**

`anthropic-version`, `anthropic-beta` and `anthropic-workspace-id` are the three optional headers of List Session Threads (`GET /v1/sessions/{session_id}/threads`), a beta Managed Agents endpoint of the Claude API. The first and third are strings, and `anthropic-beta` is an array of `AnthropicBeta` values. Anthropic's example requests for this endpoint set two of them as follows:

```
anthropic-version: 2026-10-21
anthropic-beta: managed-agents-2026-04-01
```